**Q: How would you tell whether a research organization's AI adoption is real or just talk?**

Professor Daniel MacArthur of the Garvan Institute of Medical Research proposed a test in his Q&A with Anthropic. Expressing excitement and support for AI is easy, he said. The big test is how fast an organization can go from having a postdoc who is excited about agentic coding tools to that postdoc using them to write real software.

According to MacArthur, "It's not just about setting up an enterprise agreement." An organization has to work out how to support its teams, build the right guardrails, and clear everything out of their way so they can start executing as quickly as possible.